A public health unit is growing by fifteen people next quarter, and Hannah, one of its organization owners, can see that there isn't enough room for them in Claude for Government. She has looked for a plus button beside the seat counts and found none.

The **Seats** page only displays numbers, so the count an organization holds is changed somewhere else, and who changes it depends on billing. In the default case, Hannah asks a tenant administrator to change how many seats her organization holds. The exception is an organization that manages its own billing account. There, a Primary Owner makes the change using Seats on the Billing page. Hannah's first step is to find out which arrangement applies to her unit, and then she takes the request for fifteen more seats to either the tenant administrator or a Primary Owner.